**Keeping the copy you already have**

Rafael, a consultant, often works on client networks that block his git host. Each session, Claude Code tries and fails to download his plugin catalog again, and he wants it to stick with the copy on disk.

One environment variable does that for a marketplace, the catalog Claude Code installs plugins from. With it set, Claude Code skips the re-clone and keeps the existing checkout when its background check can't reach the host.

Bash or Zsh:

```bash
export CLAUDE_CODE_PLUGIN_KEEP_MARKETPLACE_ON_FAILURE=1
```

PowerShell:

```powershell
$env:CLAUDE_CODE_PLUGIN_KEEP_MARKETPLACE_ON_FAILURE = "1"
```

The skip applies only to a checkout that already contains `.claude-plugin/marketplace.json`. A marketplace that was never cloned, or whose clone stopped partway, still gets the clone attempt. Rafael should therefore add each marketplace once while he's online, before visiting a client.